Reviewing a coding agent's setup, a security reviewer sees that every check passed and wonders whether that means the agent cannot send data out through a host it may reach.

It does not mean that. In the openshell-policy design from anthropics/claude-quickstarts, NVIDIA OpenShell's prover checks a sandbox's policy against a boundary, the signed ceiling on network access. According to the design's architecture document, such a proof shows that a policy stays inside the boundary and says nothing about how allowed requests are used.

Query strings, headers and bodies are outside the proof. So is everything after a WebSocket upgrade: from that point OpenShell relays bytes uninspected and logs no further decisions. The document's threat model lists nothing in the design that holds an agent sending data out through an allowed host, and points to "Writing a ceiling" in the README.